**Q: I'm printing Claude's streamed reply in a Node CLI. What's the right way to get each chunk on screen as it arrives?**

With the Anthropic TypeScript SDK, write every text delta (the small piece of new text in each streaming event) using `process.stdout.write()`. That displays the output immediately, so the reader watches the Claude API response build up in the terminal.

```typescript
import Anthropic from "@anthropic-ai/sdk";

const client = new Anthropic();

const stream = client.messages.stream({
  model: "claude-opus-5-6",
  max_tokens: 64000,
  messages: [{ role: "user", content: "Write a story" }],
});

for await (const event of stream) {
  if (
    event.type === "content_block_delta" &&
    event.delta.type === "text_delta"
  ) {
    process.stdout.write(event.delta.text);
  }
}
```

The `if` condition selects only the events that carry text, and each piece is written the moment the loop receives it.